"The big model will catch the mistakes," reasons a developer at a fitness-tracker company, who plans to turn down how hard the cheaper Claude model works in a code-repair agent and let the stronger one compensate.

This plan touches two Claude Platform controls: effort on the executor, the model that runs the loop, and the advisor tool (beta), through which it consults a stronger model. They interact, because an advisor helps only when consulted. In Anthropic's measurements on earlier models, one pairing on SWE-bench Pro consulted on most tasks at default effort but on few once effort was lowered. It then scored below the executor running alone at its default effort.

The developer should log the consult rate before and after the effort change, compare the score with the executor alone at default effort, and restore the effort if consultations collapse.